**Making the Connect button appear**

Claude shows administrators a **Connect** button in auto-connect setup when the connector's authorization server metadata lists a particular scope under `scopes_supported`. There is an alternative for developers who prefer to leave it unadvertised: a message to `mcp-review@anthropic.com` asking for the directory listing to be marked. The scope lets its holder enable Enterprise Managed Auth and set the trusted issuer for a single customer workspace. Express admin setup, part of that Claude Team and Enterprise plan feature, requires it, and its name is `ema_issuer:manage`.